A 409 error on a Claude Managed Agents (beta) agent update signals that the version number sent differs from the agent's current one. The API returns it even if the request asks for values the agent already has. Reading the agent again and then repeating the update is the fix. The check comes from the optional `version` field, whose minimum accepted value is 1.